**Questions to ask before using the Receipts plugin**

Receipts, a Claude Code plugin in the Claude plugin marketplace, generates a personal impact report on how someone has used Claude Code. The questions below help decide whether it suits a particular need.

*Is the goal to account for your own usage?* Receipts is built for that. Its stated purposes are making the case for your Claude Code usage to a manager and supporting a self-review.

*Does the report contain what you want to show?* It covers three things: the work you shipped, which projects that work went into, and the portion of your Claude Code usage that each project accounts for. Someone who divided their time between several projects would see each project's share.

*What information leaves your computer?* According to the marketplace listing, the mining of your data happens locally. A small aggregate summary made up of counts and project names is sent in order to write the report, and the listing says that nothing beyond this summary is sent. The names of your projects are included in it.

*Who receives the finished report?* The listing says that the plugin saves it in your home directory, that it stays on your machine, and that it is not published anywhere. You will find it there when preparing a self-review or a conversation with a manager.